**I assumed every bug I hit in Claude Desktop's Code tab belongs on the Claude Code GitHub repo. Is that right?**

Not every one. GitHub Issues is the place for problems that also reproduce in the standalone `claude` CLI, the terminal version of Claude Code. Try the same thing in your terminal first. If the problem shows up there as well, search the existing reports or file a bug at https://github.com/anthropics/claude-code/issues. For help with the desktop app otherwise, open Help → Get Support in the app or visit https://support.claude.com/. Should you post logs to a public issue, review the excerpts beforehand, since they can include file paths and other details from your environment.